A contractor has left Nadia's game studio, and she must look at one stored login, then change it or get rid of it. She copies the line that created it, swaps the method name, and leaves the container's ID in first position, which is the wrong argument.

With beta Managed Agents in the Anthropic TypeScript SDK, the methods that act on a single credential in a vault take `credentialID` first, not `vaultID`:

```ts
client.beta.vaults.credentials.retrieve(credentialID, { ...params }); // GET
client.beta.vaults.credentials.update(credentialID, { ...params });   // POST
client.beta.vaults.credentials.delete(credentialID, { ...params });   // DELETE
client.beta.vaults.credentials.archive(credentialID, { ...params });  // POST .../archive
```

The first three call /v1/vaults/{vault_id}/credentials/{credential_id}, and `archive` posts to that path's `/archive` subpath. `delete` returns `BetaManagedAgentsDeletedCredential`, whereas `retrieve`, `update` and `archive` each return `BetaManagedAgentsCredential`.